PopHIVE Public Health Data is described in its Claude marketplace listing as a fit for epidemiologists, public health researchers and policy makers. The listing extends that audience to "anyone analyzing population health trends." This is the listing's own characterization of who the plugin suits; the plugin itself provides access to PopHIVE's public health datasets from Yale School of Public Health.